**When copying from Claude Code leaves the clipboard empty**

Ben, a technical writer, runs Claude Code in iTerm2, usually inside tmux. He uses the copy command, switches to his editor, pastes, and gets whatever he had copied earlier. His workaround is dragging the mouse across the terminal and cleaning up the text afterward.

The obstacle is an iTerm2 preference called "Applications in terminal may access clipboard". Claude Code 2.1.121 (April 28, 2026) changed `/terminal-setup` to enable that setting so that `/copy` works, including from tmux.

On version 2.1.121 or later, Ben runs the setup command in a Claude Code session and then tries the copy again:

```text
/terminal-setup
/copy
```

This particular change concerned iTerm2, and it saves Ben from searching the terminal's preferences for the setting himself.